The founder of a bookkeeping-assistant startup planned to onboard a customer into Anthropic's safeguards program entirely by clicking through the Claude Console. She can't find a button to get the list of qualifying companies, a place to record her match, or a way to add the customer.

For a platform offering Enterprise Frontier Safeguards (EFS), the API covers each gap:

- **Getting the eligibility list:** the Console has no download for it, so download the list with the API.
- **Recording a match:** when the **Eligibility list version** control is missing, the Console can't record a list match. Mark a customer found on the list through the API.
- **Adding the customer:** when **Add user profile** is missing, create the user profile with the API.

The eligibility list and marking samples need the latest client SDK or `ant` CLI.